`modelOverrides` is a Claude Code setting introduced in version 2.1.73. It maps entries in the model picker to custom provider model IDs, with Bedrock inference profile ARNs as one example of such an ID. The same release changed the default Opus model on Bedrock, Vertex, and Microsoft Foundry to Opus 4.6; on those providers the default had been Opus 4.1.